An engineer on a machine learning team has to justify the budget for adapting a general model to her company's industry. Her director asks whether tuning for one field really cuts down on bad answers. She can point to SK Telecom (SKT), the Korean operator that uses Claude in Amazon Bedrock for customer service. According to Anthropic's case study on SKT, the proportion of low-quality responses in SKT's Telco fine-tuned model decreased by 68% compared to the base model. The comparison matters for her argument: the 68% figure sets the telecom-tuned model against the base model, and it counts the share of responses judged low in quality. She should present it as the case study's reported result for SKT, without extending it to other industries.